**`WorkspacePolicyViolationErrorDetails`**

`WorkspacePolicyViolationErrorDetails` is an object in the Claude platform's Workspaces API that describes a request breaking the organization's Workspace Policy. It holds the error code `workspace_policy_violation` and a `field` of type `WorkspacePolicyField`, which names the request field that the broken rule applies to. The documented value of `WorkspacePolicyField` is `"external_key_id"`, though other values may be returned.

```
error_code: "workspace_policy_violation"
field: WorkspacePolicyField

WorkspacePolicyField = "external_key_id"
```